When a computer use harness downsizes a screenshot before sending it, Claude's click coordinates (`api_x`, `api_y`) come back in the resized display space and must be mapped to the real screen before the click executes. The mapping multiplies by screen size over display size on each axis:

```python
screen_x = int(api_x * (screen_w / display_w))
screen_y = int(api_y * (screen_h / display_h))
```

Anthropic's computer and browser use best practices article, dated May 13, 2026, packages these two lines as `scale_coordinates` and calls it with the native dimensions as the screen size:

```python
screen_x, screen_y = scale_coordinates(api_x, api_y, display_w, display_h, native_w, native_h)
```